SIGTERM does not immediately reach the cleanup code of a Python webhook handler that uvicorn serves for a self-hosted Claude Managed Agents worker (beta). That cleanup, a `shutdown()` coroutine that cancels running work tasks and waits for them, is awaited from the host's shutdown hook, for example as `await shutdown()` after `yield` in a FastAPI lifespan. The hook runs only once uvicorn has let open requests finish. To put a limit on how long that takes, configure uvicorn's `--timeout-graceful-shutdown`.